Until last week, a hiking app's trail-report agent ran from one command that both picked up sessions and executed them. The team then added a script that starts a container for each session, and they wonder whether authentication just became their job.

It did. In Claude Managed Agents (beta), each claimed work item can carry a `secret` that Anthropic issues for that session, and who delivers it to the self-hosted worker depends on how the work is claimed.

When claiming and running share one process, the secret travels automatically. That covers `ant beta:worker poll` without `--on-work`, and the SDK's `EnvironmentWorker` with `run()` (Go: `Run()`).

With `ant beta:worker poll --on-work` or an SDK poller, the team's own code stands between claim and worker, so that code has to forward the secret. It should reach only the sandbox that serves that session.